Deleting a storage destination on Claude Platform on AWS leaves the S3 bucket behind it in place. Deletion isn't possible after a workspace has used that bucket, because the bucket is then tied to the organization. When you write a custom IAM policy for Enterprise Frontier Safeguards (in beta), the `aws-external-anthropic` action that grants destination deletion is `DeregisterAccountExternalStorage`.